**Changing who is in a Zoom mention group**

Adding someone to a Zoom Team Chat mention group might look like a write, and removing someone might look like a delete, but the Zoom plugin's granular scopes reference in anthropics/knowledge-work-plugins treats both as updates to the group. Editing the group's information falls in the same class. The OAuth scope for all of these actions is one of:

```
team_chat:update:mention_group
team_chat:update:mention_group:admin
```